**A sales team keeps asking how the product stacks up against a rival**

Priya works in product marketing at a payroll software company. Account executives keep asking her how the product compares to a rival, and each time she copies lines from the rival's website into a slide by hand. She wants one set of materials that sales can both present and search.

Claude Cowork fits this job, and Claude Academy describes it as a marketing use case of about 10 minutes. Priya gives Claude the competitor's site, pricing page and recent announcements along with her own positioning doc. Claude reads the competitor's materials against that positioning, writes up where her company wins, where the competitor wins and where it is a draw, and produces two files: a PowerPoint deck for sales and an Excel workbook that holds the feature-by-feature matrix.